Users of a database tuning assistant can press an upgrade button partway through a session to bring in a different, stronger guiding model. The developer wonders what else has to change once that button exists.

The assistant uses the advisor tool (Messages API, beta header `advisor-tool-2026-03-01`), where an executor model consults the advisor model named in the tool's `model` parameter. Going from `claude-opus-4-8` to `claude-opus-5-6` changes the result format. Earlier `advisor_tool_result` blocks hold plaintext `advisor_result` content in `text`, and later ones hold `advisor_redacted_result` content in `encrypted_content`. One conversation can thus contain both, so the application should handle each variant by checking `content.type` and send every block back unchanged.

The switch is also an edit to `tools`. That needs extra care when the conversation contains thinking blocks, so the developer should review the advisor tool's multi-turn conversation guidance first. The new advisor must form a valid pair with the executor.